A skeptical senior analyst reads that an AI triage tool saves time and asks the obvious follow-up: is it also right? Faster wrong answers would not help her team.

Anthropic's Detection Platform Engineering team addressed this for CLUE (Claude Looks Up Evidence), its Claude-powered detection and response platform, and said that accuracy was harder to quantify than speed. CLUE assigns each alert a disposition, meaning a verdict of false positive, true positive, malicious, or expected behavior. The team reviewed those dispositions and tracked disagreements. At the time Anthropic wrote about CLUE, the team was still building the feedback loops needed to understand how often Claude catches something analysts would have missed, and how often analysts catch something Claude missed. Anthropic listed accuracy as something the team was still learning to measure.